**Which tools does Configure Memory give Claude? Exact names, please.**

The Configure Memory plugin in the Claude marketplace lists five tools: configure_profile_read, configure_profile_search, configure_profile_remember, configure_profile_remember_many and configure_profile_forget. All five names begin with configure_profile, after the Configure profile, the portable memory that goes with a user between AI assistants. They sit alongside the actions that the plugin's listing describes: Claude can show what is in the profile, search it when help depends on something saved, save one thing or a few things at once, and delete a memory that it saved.